# Questions about expected responses when testing Claude connector file transfers

These answers apply to curl tests of an MCP server that uses the experimental `io.modelcontextprotocol/files` extension. An upload has two calls: the first returns a `requestState` value, and the second sends it back so that the tool runs.

**What should a tampered second call return?**
Error `-32602`, with the tool left unrun. That holds for a changed argument, for a call from another user, and for a `requestState` with one letter altered in the middle or 10 places from either end.

**What about authentication?**
A call with no token, or with an invented one, gets `401`.

**What if the file never arrived?**
The server responds with `isError: true`, and does the same when the uploaded bytes have another size.

**When does `-32021` appear?**
It answers a first call whose declaration of the extension has no `upload`.

**Can one first call serve all of these checks?**
No. Begin each check with a new first call.

**Must a repeated second call be refused?**
The requirement applies when running the tool twice is unsafe. A repeat of a second call that succeeded then receives `-32602`. If two copies arrive at once, the tool runs a single time, and the other copy receives either `-32602` or `isError: true`.

**How is a download checked?**
Call the tool for a file of 300 bytes or more that doesn't repeat. Fetch the URL of its download target with `curl` twice, first whole and then with `--range 100-199`, using a new URL the second time if URLs are single-use. Storage that serves parts returns `200` for the first fetch, then `206` with bytes 100 to 199 of the file.